**What's the asyncio wiring for running the Claude Managed Agents session tool runner and my own stream handler at the same time?**

Start `runner.until_done()` as a task in an `asyncio.TaskGroup`, await your own loop, then cancel the task. `TaskGroup` needs Python 3.11+.

```python
import asyncio

from anthropic import AsyncAnthropic, beta_async_tool

@beta_async_tool
async def run_tests(test_path: str) -> str:
    return "All 42 tests passed."

async def main() -> None:
    client = AsyncAnthropic()
    runner = client.beta.sessions.events.tool_runner(session.id, tools=[run_tests], max_idle=None)
    async with asyncio.TaskGroup() as group:
        running = group.create_task(runner.until_done())
        await follow_session(client)
        running.cancel()

asyncio.run(main())
```

`follow_session` is yours to write with the async client. It streams events, sends the `user.message`, answers paused calls and reconnects until the turn is over. Meanwhile the runner executes allowed custom tool calls such as `run_tests` and sends their results.